Mei teaches an evening course on business reporting and wants to learn a data assistant well enough to show it to her students. She has no company data to load. Her first attempt with the sample stopped after a setup error, and she would like to continue from there.

The analytics-demo skill in Atlan's Analytics Agent plugin, available in the Claude marketplace, covers both needs. It guides a demo of Analytics Agent with sample data, metrics and dashboards, so Mei does not need data of her own. The skill is used in three cases: when someone wants to try or learn Analytics Agent, when someone wants to resume a demo, and when a paused sample has to be recovered after a setup error. Mei can ask to recover her paused sample and carry on learning.